Choosing between the Google managed and the Anthropic managed version of Claude Models on Google Cloud does not decide whether Claude can keep files across sessions. Both offerings support that capability through the Messages API, and both do so with all models. The capability comes from the memory tool, in which Claude requests file operations and the developer's application executes them against its own storage.